"AI-nization" is Rakuten's name for its strategy of weaving AI throughout its entire business operations. According to Anthropic's case study on Rakuten, the strategy includes building AI agents and large language models in two ways: using the best open models, and from the ground up. Rakuten counts "AI-nization ratio" among its key metrics, alongside innovation velocity and test coverage.